A sales development rep at a payroll software company hears about a fast-growing logistics firm at a trade show. She has its website address, but her team has never tracked it, so searching her workspace turns up nothing.

The account-research skill of the Common Room plugin, in Anthropic's knowledge-work-plugins repository, covers this case. When a company isn't in the user's Common Room workspace, the skill tells Claude to look it up in Prospector, which holds companies that aren't in the workspace. The query goes to `ProspectorCompany` with `groupWebsite` `eq` the domain. It requests six fields: `description`, `employees`, `revenueRange`, `subIndustry`, `technologies` and `location`.

The operator matters. The skill requires an exact match with `eq`, because `like` returns unrelated companies, and the rep could end up reading about a different business.